**Must I open an event stream just to see what state a Claude Managed Agents session is in and how much it has used?**

No stream is needed for that. With the Python SDK, retrieve the session by its ID and read two attributes from the returned object, `status` for its state and `usage` for its usage:

```python
session = client.beta.sessions.retrieve(session_id="sesn_011CZxAbc123Def456")
print(session.status, session.usage)
```

The method lives under the beta namespace, `client.beta.sessions`, and `session_id` is the `sesn_...` identifier of the session you want. One `retrieve` call gives you both values. As an example of a status check, code that reconnects to a session can compare `session.status` with `"terminated"` and stop when they match.